A portfolio operations partner is standardizing reports for a company that runs factories, and he wants to know which plant and product figures belong beside the financial statements. The datapack-builder skill in the investment-banking plugin of Anthropic's financial-services GitHub repository lists key metrics for Manufacturing/Industrial companies to capture in a data pack, its standardized Excel workbook.

The metrics are production capacity and capacity utilization %, units produced by product line, inventory turns, gross margin by product line and order backlog. Each takes the format that fits what it measures, since the skill reserves $ for money and omits it for counts. Units and capacity are numbers with no $, utilization is a percentage, and revenue and costs are currency.